The logs of a garden-design app fill up overnight with one rejected request after another. The app sends yard descriptions to Claude Haiku 5.5 through the Claude API, and the on-call developer finds a message of this form, with the requested level in place of `{level}`:

```text
output_config.effort '{level}' is not supported when thinking is disabled on this model. Use effort 'high' or below, or enable thinking.
```

This 400 `invalid_request_error` reports a clash between two settings. The request turned thinking off and also asked for `xhigh` or `max` effort. Claude Haiku 5.5 refuses that pairing, and so do Claude Opus 5 and Claude Sonnet 5.5.

The developer should look at `thinking` and `output_config.effort` together and change one of them. Either effort comes down to `high` or lower, or the request moves to adaptive thinking, which means omitting `thinking` or sending `{"type": "adaptive"}`.